Adjusting, pivoting, or returning to the Idea stage are the three paths open to a founder whose minimum viable product (MVP) has not moved meaningfully toward product-market fit benchmarks over three or more iteration cycles. The choice among them should follow from what Claude answers in a diagnostic built on the founder's retention data, user feedback, and original problem hypothesis. That advice appears in the MVP stage chapter of Anthropic's guide "The Founder's Playbook: Building an AI-Native Startup."